A bookkeeping agent writes month-end summaries through a custom `write_summary` tool, and the text streams in quickly. The team then gives it a computer use toolset entry so it can operate a desktop ledger program, and the Claude API rejects the request.

The cause is a header the team had added for speed: `fine-grained-tool-streaming-2025-05-14`. This beta header turns on fine-grained tool streaming, which sends tool input without server-side buffering or validation. It cannot be combined with a computer use or browser use toolset entry, and a request that sends both is rejected.

The team removes the header and sets `eager_input_streaming` to `true` on `write_summary`, along with any other user-defined tool that needs fast input. Streaming stays enabled on the request. The summaries still arrive unvalidated, so their JSON parse remains guarded.